**Archiving Claude Enterprise content for eDiscovery, supervision, and retention**

Retention, supervision, and eDiscovery requirements under regulations such as SEC Rule 17a-4 and FINRA rules are supported for Claude Enterprise by a compliant archive from Global Relay. Four kinds of content are captured in it: conversations, files, artifacts, and projects. Capture happens over the Claude Compliance API from Anthropic. Setup in Claude Enterprise begins with the Primary Owner enabling that API, followed by creating an access key and connecting the organization to the provider.